**SDK version and attribution on `bedrock-runtime`**

Whether a Claude request on Amazon Bedrock's `bedrock-runtime` gets attributed to an end customer depends partly on SDK version. Older clients need the user profile ID added manually, or attribution is missed. The newest release accepts the ID just as the `bedrock-mantle` client does, writing it into the body. Some models require an earlier SDK version, so confirm yours before moving up. The client is `AnthropicBedrock`, named `BedrockBackend` in Java, `bedrock::Client` in Rust, `Anthropic::BedrockClient` in Ruby, `Bedrock\Client` in PHP, `AnthropicBedrockClient` in C#, and `bedrock.WithLoadDefaultConfig()` in Go.